A sandbox credentials file for Linked billing (Claude Platform OAuth, beta) is JSON that holds a customer's OAuth `access_token` and the `expires_at` time when it lapses. Write a token into it only if more than 30 seconds remain before `expires_at`. The Anthropic SDK uses the same field to decide when to look at the file again: it rereads the file in the last 2 minutes before that time, except in Java, where the window is the last 30 seconds.